A ferry operator's timetable tool runs one lane of agent work per route. The developer wants each stalled lane to show why it stopped, but her handler looks for an explanation on every status event and finds none on most of them.

Claude Managed Agents attaches a `stop_reason` to two idle events. `session.status_idle` carries it for the session as a whole, and `session.thread_status_idle` carries it for an individual thread, which is what each lane represents. The per-route explanation therefore comes from the thread's idle event.

Three more events complete the set of thread status transitions: `session.thread_status_running`, `session.thread_status_rescheduled` and `session.thread_status_terminated`. They are useful for colouring the lane. Thread status events are mostly seen in multiagent sessions like this one, although a single-agent session's primary thread also emits `session.thread_status_idle` when it pauses at a session budget.